Code that handles 429 errors from the Claude API can't use the error type to learn whether usage grew too fast or exceeded a rate limit, since both cases report `rate_limit_error`. On the Messages API, the distinguishing field is `error.details.error_code`. When the cause is a ramp limit, meaning the cap on growth in token usage, the field holds `ramp_limit_exceeded`. The relevant part of the JSON response looks like this, with other fields omitted:

```json
{
  "error": {
    "details": {
      "error_code": "ramp_limit_exceeded"
    }
  }
}
```